A customer support manager fields messages from people asking for the data held about them, and wants one written record of who answers, where to look and how fast.

The privacy-legal plugin in Anthropic's claude-for-legal GitHub repository holds this in the "DSAR process" section of its practice profile; a DSAR is a data subject access request. The section records the rough monthly volume, the handler (privacy team, support team or automated), every system where user data lives (such as prod DB, analytics, support tickets and backups), the method for confirming that the requester is the data subject, and the internal response SLA, or target response time.

The template supplies no number for the SLA. It says to research the applicable regulatory deadlines for each regime in the company's footprint and cite primary sources before committing. In `/dsar-response`, the systems list drives the locate step and the SLA drives deadline calculations.